Ample Computer, a hosting plugin in the Claude marketplace, works from either a description or existing code, according to its listing. The user tells Claude what they want to build, or shares code they already have. Claude then deploys the project and publishes it online with a live web link. The listing says the user does not need to set up servers, Docker or a cloud dashboard.